**`/contact_center/flows/{flowId}/entry_points`**

This Zoom Contact Center API path manages the entry points of one flow. GET lists them, POST adds them and DELETE removes them. A different endpoint, `/contact_center/flows_entry_points`, joins the words with an underscore, takes no flow ID and lists entry points on GET. The Zoom plugin's endpoint inventory gives these operation IDs, including the lowercase "entry" in `ListentryPoints`:

```
GET    /contact_center/flows/{flowId}/entry_points   ListFlowEntryPoints
POST   /contact_center/flows/{flowId}/entry_points   AddFlowEntryPoints
DELETE /contact_center/flows/{flowId}/entry_points   RemoveFlowEntryPoints
GET    /contact_center/flows_entry_points            ListentryPoints
```